Aisha looks after sixty Macs at an engineering consultancy. She added an update setting to the managed profile she already deploys for Claude Desktop, but Claude Duet for Mac kept updating itself. Her workaround has been to message each employee with instructions.

A second configuration profile is the fix. From Claude Desktop's profile, Claude Duet's computer use and folder features follow only the computer use, folder, and organization limits. To apply other settings, an admin deploys a separate profile for this preference domain, using the same key names:

```
com.anthropic.aibo.macOS
```

The keys include `forceLoginOrgUUID`, `disableMultiAccount`, `disableAutoUpdates`, and `computerUseEnabled`. For her case, `disableAutoUpdates` set to `true` turns off automatic updates and Check for Updates, so she deploys new versions herself. Values count only when the profile enforces them, and sign-in limits apply the next time the app opens.